**Doesn't the harness hash check protect me even if my allowlist is loose?**

*I've been treating it as a second line of defense for `/claude-api hillclimb`.*

That overrates it. The eval scaffold's harness-integrity gate, which makes the runner exit when its harness files no longer match the hash recorded with `--approve-harness`, is a change detector. It is layered on top of the allowlist and isn't a second security boundary. An agent that can already write anywhere you can is not stopped by it. That job belongs to the scope of the allowlist entry, the session permission under which the eval runner command executes, so keep that entry to the single runner command.